`limit=5000` requests the largest page that the Activity Feed of Anthropic's Compliance API will serve: 5,000 activities. The ceiling is the same for window polling and for cursor-driven incremental reads.

```bash
curl --fail-with-body -sS -G \
  "https://api.anthropic.com/v1/compliance/activities" \
  -H "x-api-key: $ANTHROPIC_COMPLIANCE_ACCESS_KEY" \
  -H "anthropic-version: 2026-10-21" \
  --data-urlencode "limit=5000"
```

Results larger than one page are collected over additional requests, with the response's `has_more` field indicating whether to continue.